**I assumed MCP's amendment rules were written in response to some leadership crisis. Was that the case?**

No. SEP-2085, created on 2025-12-05, set the procedures while the Model Context Protocol project's leadership was stable, in order to ensure continuity and give clear guidance for future situations. On the amendment side, the problem was an absence: no defined process existed for changing the governance document itself, even though the structure might need to adapt as the project grew. That could have led to ad-hoc changes made without proper community input, or to confusion over who had the authority to make them. SEP-2085 is Final and records the design as accepted, without later changes.